Wen's cleanup script lost its network connection halfway through a run, so she started it again from the top. On the second pass, several calls that had worked a minute earlier came back with `404`, and she wondered whether she had broken something.

Her script calls the Delete Connector Request Block endpoint, `DELETE /v1/organizations/connector_request_blocks/{directory_connector_id}`, part of the beta Connectors API for Claude Enterprise organizations. It removes the block that keeps members from asking for one directory connector. The endpoint returns `404` whenever the connector is not blocked, and that includes a connector whose block was already removed. Repeating a successful deletion therefore produces `404`.

Before treating every `404` as "already done", Wen should confirm that her requests send `anthropic-beta: ce-connectors-2026-09-16`. Leaving that header out also returns `404`, exactly as if the endpoint did not exist.